**What does `claude.googleapis.com` do? Can I skip it on a project that only makes a few test calls?**

You can't skip it. `claude.googleapis.com` is the Google Cloud service that serves the API for Claude Models on Google Cloud (Anthropic managed), and it also defines the product's IAM permissions. Calls fail on a project where it isn't enabled. The requirement applies to every project that makes calls, so enabling it on production does nothing for your test project.

Enable it together with the second required service, the Marketplace service that attributes usage to your subscription:

```bash
gcloud services enable claude.googleapis.com \
  anthropic-managed-claude.cloudpartnerservices.goog \
  --project=my-project-id
```

Put your own project ID in place of `my-project-id`. A newly enabled service can take a moment to apply.